Among the Claude marketplace plugins categorized under both Engineering and Code is one from Kasadara Technology Solutions. That company's listing carries the Verified developer tier, which means that Anthropic has verified the identity of the developer. The plugin, which offers AI coding agents a skill for software engineering work, is called Codetenet.